What URL goes into the claude.ai connector for a Model Context Protocol (MCP) server behind a Claude Enterprise MCP tunnel? It is not the server's internal HTTP or HTTPS address. Build it from the tunnel domain, a name placed in front as a subdomain, and the server's path. A domain of `abc123.tunnel.anthropic.com`, the name `docs` and the path `/mcp` give `https://docs.abc123.tunnel.anthropic.com/mcp`. The name belongs to the route, the per-server entry in the tunnel stack that holds the internal URL.